**My script crashes reading `completed_at` from Claude Academy enrollments. I assumed it's just null until someone finishes.**

That assumption is the cause. In enrollments from the Admin API, `completed_at` sits inside the `status` object and is present only when `status.type` is `completed`. For any other status the field is absent altogether, as in this in-progress one:

```json
"status": {
  "type": "in_progress"
}
```

On a completed enrollment, `status.completed_at` gives the time at which the member finished the course. It can still be `null`, and in that case the course is complete but the date isn't known. Check `status.type` first, read the date only for `completed`, and allow for `null`. Using a non-null date as your completion test would miss members whose date is unknown.